Before asking for budget to adopt a new tool, a fund's chief financial officer wants a plain list of what it would actually produce for his team, whose portfolio data lives in Chronograph.

For the Chronograph GP plugin in the Claude marketplace, which serves general partner (GP) teams in private capital, the list has five items, each built from Chronograph data:

1. Portfolio-company one-pagers.
2. Fund quarterly review packs.
3. Markup/markdown briefs, covering which holdings were valued up or down.
4. TVPI attribution, which breaks a fund's total value to paid-in multiple into company contributions.
5. Budget-vs-actuals analysis.

Each output has a matching component in the plugin, such as `chronograph-markup-markdown-brief` for valuation changes and `chronograph-budget-vs-actuals-variance` for plan comparisons. He can set these five against the reports his team now assembles by hand.